One Java codebase may stream from Claude through two entry points, the regular Messages client in some places and the beta client in others. The helper that turns stream events into a finished message must be picked per entry point. Look for `.beta()` in the call chain: a request sent via `client.beta().messages()` needs `BetaMessageAccumulator`, and one sent via plain `client.messages()` is handled by the Anthropic Java SDK's `MessageAccumulator`.